Claude Code, Fast mode, and Claude Security are listed as separate capabilities in Claude Enterprise custom roles. The Claude Code capability gives access to Claude Code. Fast mode gives access to faster model options for Claude Code. Claude Security covers finding and fixing security vulnerabilities in code with Claude, although starting fixes isn't possible when the Claude Code cloud sessions capability is off.